**Review comments on a self-hosted sandbox proposal for Claude Managed Agents**

The proposal under review lists these names for a Claude Managed Agents deployment:

```
config:{type:self_hosted}
ant beta:worker run
memory_sync_interval
```

**Comment 1: the key is missing.** The config line correctly selects a self-hosted sandbox, but setup for this mode involves `ANTHROPIC_ENVIRONMENT_KEY`, and the proposal never mentions it.

**Comment 2: the memory list is incomplete.** Including `memory_sync_interval` signals that memory stores are planned. In self-hosted sandboxes, memory stores also involve `memory_sync_deletions` and `ANTHROPIC_WORK_SECRET`. Please add both.

**Comment 3: only one worker name appears.** The `ant` command-line tool has `ant beta:worker poll` as well as `ant beta:worker run`. On the code side, the related identifiers are `EnvironmentWorker.run`, `EnvironmentWorker.handle_item`, `environments.work.poller(drain)` and `beta_agent_toolset`. State which ones the deployment relies on.

**Comment 4: decide on webhooks.** Self-hosted sandboxes include webhook-driven wake. Should the team adopt webhooks, the work includes registering an endpoint and HMAC signature verification, so both need to be in the estimate.

**Comment 5: security has no owner.** With self-hosted sandboxes, it is the customer who owns hardening, egress, key custody and trust boundaries. The proposal is silent on all four. Key custody deserves attention in particular, given that comments 1 and 2 add a key and a secret to the deployment.